**Q: I'm building a little dashboard that sorts our Bedrock memory stores by most recent change. Does archiving one bump its timestamp? And how do I tell whether a store is archived at all?**

Archiving does bump it, but only once. On a Managed Agents memory store (a named container for agent memories) in the Claude API beta on Amazon Bedrock, `updated_at` records when the store was last changed. Archiving the store sets `updated_at` too, the first time only.

To check archive status, read `archived_at`. It holds the date-time when the store was archived and is null if the store hasn't been archived. A freshly created store can look like this:

```json
{
  "archived_at": null,
  "created_at": "2026-03-15T10:00:00Z",
  "updated_at": "2026-03-15T10:00:00Z"
}
```